Priya builds internal tools at a small logistics firm and uses Claude Max for everyday work. She wants to try calling Claude from a script of her own and asks whether her subscription has anything that helps pay for those programmatic calls.

Monthly API credits fit her case. They are offered for Claude Max, Ultra, and Team plans, so her Max plan is one of the plans they are offered for, as are a colleague's Ultra plan and a company's Team plan. To check on them, Priya opens the Claude Console and goes to **Settings > Billing** in her linked Console organization. All credits appear there with their amount and expiry date. The API usage from her script is never charged to her Claude plan.